**What's the Go SDK name for the setting that lets a restricted sandbox talk to MCP servers, and is it on out of the box?**

In Go it's `AllowMCPServers`, and it starts off. The field is `allow_mcp_servers` in the `networking` config of a Claude Managed Agents (beta) cloud environment that uses `limited` networking, and its default is `false`. Set to `true`, it permits outbound access to the MCP server endpoints configured on the agent, on top of the hosts you list in `allowed_hosts`. Capitalization differs across SDKs: Java uses `allowMcpServers`, PHP `allowMCPServers`, and C# `AllowMcpServers`. The Python version looks like this:

```python
environment = client.beta.environments.create(
    name="mcp-agent",
    config={
        "type": "cloud",
        "networking": {"type": "limited", "allow_mcp_servers": True},
    },
)
```